**Asking for a summary that work can resume from**

Kwame's grant-writing chat, built on the Anthropic Python SDK, shortens long sessions with the instruction "summarize this." Afterward the chat suggests angles that the writer already rejected.

He is doing manual context compaction, replacing history with a summary, and his prompt is the weak part. The `SUMMARY_PROMPT` in the Claude Cookbook's chat example (November 2025) asks for a continuation summary with five sections:

1. **Task Overview**: core request, success criteria, constraints
2. **Current State**: what is completed, files and outputs
3. **Important Discoveries**: decisions, errors, approaches that failed and why
4. **Next Steps**: actions, blockers, priority order
5. **Context to Preserve**: preferences, domain details, promises made

It tells Claude to be concise but complete, to err toward including whatever prevents duplicate work or repeated mistakes, and to enable immediate resumption. It ends with "Wrap your summary in `<summary></summary>` tags." Kwame sends it as a final user message.